To allow longitudinal and cross-sectional comparison of lab results, a protocol can keep one laboratory method for the whole study or route a multi-site study's work to a single central laboratory. A trial using several laboratories has to say which evaluations go to which. For every test, the writer also records its components plus the type and estimated volume of specimen. These requirements for biological specimen collection and laboratory evaluations come from Section 8.2, Safety and Other Assessments, in the protocol template of the clinical-trial-protocol skill in Anthropic's anthropics/healthcare repository.